In development, a Rust service that writes real-estate listing blurbs takes its Claude settings from the environment. In production, the key is fetched at startup and arrives as a string. A third deployment needs an extra header on every request. The developer wants to know which constructor suits each case.

Anthropic's Rust SDK (in beta) covers all three:

- `Client::from_env()` is the Rust form of a zero-argument client and fits the development setup.
- `Client::new(key)` takes the key explicitly and fits production.
- `anthropic::ClientBuilder::from_env()` accepts settings before `.build()?` finishes the client.

```rust
let client = anthropic::ClientBuilder::from_env()
    .default_header(name, value)
    .build()?;
```

Whichever route a deployment takes, build one client and clone it for each part of the service that calls Claude.